**Q: Someone told me the carousel skill in the Saypage plugin for Claude checks how the slides are cropped before anything goes out. Is that accurate?**

That is accurate, going by the plugin's Claude marketplace listing. The skill is called `carousel-post`, and it checks each slide's crop with Saypage's post preview before publishing. Ahead of that check, it plans and builds the Instagram carousel around four elements: a cover that makes people swipe, one point per slide, a summary worth saving, and one ask. The order in the skill's description is to plan and build the carousel, check the crop of every slide, and then publish.